**How to Drive a Running Web App with the Chrome DevTools Plugin**

The Chrome DevTools plugin (`chrome-devtools-mcp` in the Claude marketplace) puts a live Chrome browser under the direct control and inspection of a coding agent. It is used by asking Claude, in ordinary language, to interact with your running application in Chrome. The steps below use example prompts from the plugin's marketplace listing.

**Step 1: Have the application running, then point Claude at it.** Give the address and the action you want:

```
Open my app at localhost:3000 and click the login button
```

This request combines navigation with a click. The same family of automation tools also lets Claude type text, fill forms, upload files and handle dialogs.

**Step 2: Check the layout at a different size.** The plugin can emulate mobile devices and custom viewports, where a viewport is the visible area in which a page is displayed. This is how it tests responsive designs, which are layouts that adapt to the screen size:

```
Take a screenshot of the homepage on a mobile viewport
```

**Step 3: Look for errors after an interaction.** Form filling can be paired with a look at the browser console:

```
Check the console for errors after submitting the form
```

Each prompt describes a task in words and names no individual tool.